A recruiting-software team runs an agent that posts job listings across many sites. Most turns are routine clicks, but now and then a surprise pop-up appears or the approach stops working. The product owner asks whether those few moments justify the strongest model on every turn.

Anthropic's May 13, 2026 guidance points to the advisor tool (beta), where an executor model runs the loop and consults a higher-intelligence advisor model when needed. For computer use, Anthropic says the pattern is most useful on long-horizon tasks where most turns are mechanical clicking but occasional planning moments benefit from Opus-level reasoning. It names three such moments: choosing which tab to open, recovering from an unexpected modal, and deciding whether to abandon a strategy.

Anthropic claims close to advisor-solo quality while the bulk of token generation happens at executor rates. Its example pairs Claude Sonnet 4.6 with a Claude Opus 4.7 advisor, and it classed the technique as experimental.